After several attempts to delete a project in the new projects experience, the last Compliance API response may report that nothing was removed. That report does not prove the project is whole. A prior request could have deleted part of its sessions, or could already have deleted the project, so verify what remains instead of assuming. The response in question is the 503 with `error.details.error_code` set to `deletion_not_run` and the message "The delete was not run, and nothing was deleted.", which describes just the call that returned it.